The prompt-improvement example on Anthropic's coding solutions page (claude.com/solutions/coding) begins with a short existing prompt containing two template variables, the placeholders in double braces:

```
Classify all customer support tickets into the most relevant category. Here is the list of categories to choose from: {{CATEGORY_LIST}} Here is the content of the support ticket: {{TICKET_CONTENT}}
```

Asked "What would you like to improve?", the user answers, "Please include a rationale for the classification." The example then shows the prompt rewritten as a longer, structured one that also asks for the reasoning behind the classification decision.